**How a changed email can cost a Claude Enterprise user their access**

A Claude account is tied to the user's email address. If that address has been altered in the company's identity provider (IdP), the person could be cut off from Claude. For a related reason, admins should check ahead of the Claude Enterprise seat migration that no Claude Enterprise user is missing from the IdP. Both cautions apply to organizations whose IdP is authoritative for accounts, which is the case as soon as SCIM is enabled.